# Identifier prefixes in the Claude Tag Slack API: a glossary

The Claude API's beta organization endpoints for Claude Tag mix Slack's identifiers with their own, and the prefix tells them apart.

**`C` or `G`** begins Slack's identifier for a channel, such as `C0456EFGH`. Set Up Slack Channel (`POST /v1/organizations/claude_tag/slack_channels`) takes it as `slack.channel_id`, 2 to 32 characters.

**`T`** begins Slack's identifier for a workspace, such as `T0123ABCD`. It goes in `slack.workspace_id`, with the same length limits, and must name a workspace that the organization owns.

**`slch_`** marks the `id` of a channel set up for Claude Tag. It is stable while the channel stays set up, except that an unconfigured channel can receive a new one. Removing a channel and setting it up again also yields a new one. Since the former `id` keeps returning 404, keep the Slack identifiers too and look the channel up by them. While `id` is unchanged, so is `created_at`.

**`slws_`** marks a workspace when `sources`, the field that names the settings level behind each value, reports type `slack_workspace`. Other types include `slack_channel` for the channel itself and `slack_parent_channel` for the channel that a code channel was started from, which supplies only `instructions` and `environment_id`. For `enabled`, `environment_id`, `guest_policy` and `model`, the nearest level holding a value decides.

**`env_`** and **`ccpool_`** are the two prefixes accepted by `environment_id`, which names where Claude's sessions run. The first is an active environment of the organization. The second is a self-hosted runner pool of the organization that every member may use. The value is 1 to 64 characters, and null clears it.